**Sending `user.message` while a tool call is open**

`user.message` is the event a client sends to talk to an agent in Claude Managed Agents (beta). With async tools on, it can be sent while a tool call is open, and the agent can answer with an `agent.message` before the call's result arrives. One possible order, with status events omitted and `E1` as the call's event ID:

```text
agent.custom_tool_use      E1, deploy
user.message               "While that runs, draft the release note."
agent.message              the draft
user.custom_tool_result    E1
agent.message              the outcome of the deploy
```

Other orders are also correct, so a client shouldn't rely on this one.